Mechanics ask a repair assistant short questions, and every request repeats the same long service manual, which the app reads from the prompt cache. The developer notices that these repeated reads make up much of the token volume on Claude Fable 5.

Moving to Claude Fable 5.2 (`claude-fable-5-2`) cuts that line of the bill. A prompt cache read on Claude Fable 5.2 costs $0.20 USD per million tokens, while Claude Fable 5 charges $1 USD per million. For 100 million cached tokens read, that is $20 USD instead of $100 USD. The same pair of figures applies to the Mythos models: $0.20 USD on Claude Mythos 5.2 and $1 USD on Claude Mythos 5. Cache-read prices differ by model, so use these numbers only for these four models.